# Release briefing: version risks in a Zoom Video SDK Flutter integration

**Reference document.** This briefing draws on the Video SDK Flutter 5-Minute Preflight Runbook, found at `partner-built/zoom-plugin/skills/video-sdk/flutter/RUNBOOK.md` in the GitHub repository `anthropics/knowledge-work-plugins`. It belongs to the partner-built Zoom plugin and is intended for use ahead of deep debugging. The skill's entrypoint is `SKILL.md`, and by the runbook's own account it is a recommended operational convention and not a file that the skill requires.

**Names.** The runbook warns that "SDK/API names can drift by version." Its remedy is to validate current names against the docs or raw docs before release. The locations it lists for checking are:

- https://developers.zoom.us/docs/video-sdk/flutter/
- https://marketplacefront.zoom.us/sdk/custom/flutter/index.html
- `raw-docs/developers.zoom.us/docs/video-sdk/flutter/`
- `raw-docs/marketplacefront.zoom.us/sdk/video-sdk/flutter/`

The first two are official docs, and the last two are raw docs in the repository.

**Compatibility.** Before a deployment update goes out, the runbook has the team re-check SDK version compatibility.

**The wrapper layer.** Wrappers come up twice in the runbook. Its opening check, on the integration surface, says that synchronization of the JS/native bridge must be checked on wrapper platforms. Its fast decision tree, which pairs symptoms with likely causes, then attributes inconsistent behavior after an update to a mismatch between the wrapper version and the native SDK version.

**For the release owner.** Validate names before release, re-check version compatibility before a deployment update, and compare wrapper and native SDK versions if the app behaves inconsistently after an update.